**The `warn` assessment in the Plugins API**

`warn` is a value of `assessment` in a plugin version's `content_scan` object, returned by the Plugins API for Claude Enterprise organizations. It has two possible meanings: the scan raised a warning, or the scan failed and someone allowed the version in claude.ai. The response carries no indication that a version was allowed. If the scan already reads `warn` and the version is then allowed, `content_scan` stays exactly as it was.